After moving her summarizer onto a second thread, Mei-Ling noticed a risk in her customer service bot. The background code writes the new conversation summary to an attribute that the main chat loop also uses, and nothing coordinates the two.

The Claude Cookbook recipe "Session memory compaction" handles this in its Python class `InstantCompactingChatSession`, which calls `claude-sonnet-4-6` through the Anthropic SDK. The class builds session memory, a summary of the conversation, on a background thread while chatting continues. To keep its state thread-safe, it uses a `threading.Lock`, created in the constructor:

```python
import threading

# inside __init__
self.session_memory = None
self._lock = threading.Lock()
```

The lock is what lets the background thread safely update the shared session memory. Mei-Ling should add the same kind of lock to her session object and use it when the shared summary changes.